**Decision guide: what to automate under Anthropic's security recommendations**

Automation appears at several points in Anthropic's post "Preparing your security program for AI-accelerated offense," with conditions attached in some cases. The pressure behind it, in Anthropic's account, is that AI models excel at reversing a published patch into a working exploit and are very effective at spotting known, already-patched vulnerabilities in unpatched systems. The time between a patch and an available exploit is therefore shrinking.

**Is the risk of an automated update causing an outage acceptable?** Where it is, Anthropic recommends automating patch deployment and reboots, because manual approval steps add delay and it regards delay as the primary risk now. The recommendation is limited to cases where that outage risk is acceptable.

**Does your cloud or OS vendor offer patch automation?** Anthropic notes that most already ship it. Enabling the feature is often a simple configuration change.

**Do you maintain container images or dependency manifests?** Several open-source scanners run as one continuous integration step and annotate each Common Vulnerability and Exposure (CVE) with data from two places. One is the CISA Known Exploited Vulnerabilities (KEV) catalog of actively exploited vulnerabilities, and the other is the Exploit Prediction Scoring System (EPSS), which estimates the probability of exploitation. Prioritization then comes built in.

**Does your process depend on a spreadsheet and a weekly meeting?** Anthropic warns that such a setup is unlikely to keep up, since it advises planning for an order-of-magnitude rise in finding volume across intake, triage and remediation tracking. It suggests considering some automation to help with the volume, while keeping humans in the loop.